A backend engineer at a fintech startup, Arjun, is documenting an internal tool and needs to write down what comes back when it looks up one machine identity in the Claude API: a list, a bare ID or a full record.

Get Service Account, `GET /v1/organizations/service_accounts/{service_account_id}`, returns a `BetaServiceAccount` object. That object represents a service account, which is a named non-human identity within the caller's organization. It is a pure identity of name and organization, with authorization living on the federation rules that reference it. Because the endpoint retrieves one account by its `svac_...` ID, Arjun's tool should parse a single object. In the example 200 response, its `type` field reads `"service_account"`.

His notes should also record the credential requirement: an OAuth access token with the `org:admin` scope, since Admin API keys are not accepted.